Nadia leads a web team whose Claude Code sessions run with limits on shell commands. She has seen Claude ask to run a command outside those limits, and she has been telling developers to decline every time. She would prefer a rule to a habit.

The limits are Bash sandboxing, where the operating system restricts where Claude's shell commands can write and which hosts they can reach. The rule she wants is one key in the organization's managed settings:

```json
{
  "sandbox": {
    "enabled": true,
    "allowUnsandboxedCommands": false
  }
}
```

When `sandbox.allowUnsandboxedCommands` is `false`, Claude Code ignores Claude's requests to run a command unsandboxed.

The key addresses Claude's requests. Some tools and commands still run unsandboxed under a managed policy, and developers can exclude more commands with the `excludedCommands` key, so Bash sandboxing isn't a security boundary.